**Assistant messages and result messages**

An assistant message in a Claude Agent SDK session carries Claude's content blocks, and the text blocks among them hold Claude's words. A result message has a `subtype`, such as `success`. In TypeScript, with `messages()` as the async generator that supplies the prompt:

```typescript
for await (const message of query({ prompt: messages() })) {
  if (message.type === "assistant") {
    for (const block of message.message.content) {
      if (block.type === "text") {
        console.log(block.text);
      }
    }
  } else if (message.type === "result") {
    console.log(message.subtype);
  }
}
```

Python identifies the same things with the classes `AssistantMessage`, `TextBlock` and `ResultMessage` from `claude_agent_sdk`.